Despite its name, `LanguageModelError.contextSizeExceeded` has narrow triggers in Claude for Foundation Models, the beta Swift package for calling Claude through Apple's Foundation Models framework. It surfaces for HTTP 413, which is a request over the API's size limit, and for an invalid request whose error message includes the word `context`. The usual error for a prompt that is too long is neither. It reaches the app as an error type the package does not make public, so only a general `catch` receives it.

```swift
do {
  let response = try await session.respond(to: prompt)
  print(response.content)
} catch let error as LanguageModelError {
  // `.contextSizeExceeded` lands here.
} catch {
  // The usual prompt-too-long error lands here.
}
```